# From samplesheet to motifs: the stages of a two-condition nf-core/atacseq study

The nextflow-development skill of Anthropic's bio-research plugin, kept in the GitHub repository anthropics/knowledge-work-plugins, has a reference for nf-core/atacseq. Its guidance can be arranged as the stages of a study that has a control group and a treatment group.

**Before the run: settle the version.** The reference is written for version 2.1.2 and points to https://nf-co.re/atacseq/2.1.2/ for official documentation. Anyone updating to a new version is advised to look for breaking changes on the nf-core/atacseq GitHub releases page and to change the version in the commands.

**At setup: describe the samples.** Each row of the CSV samplesheet gives a condition or group identifier, absolute paths to the R1 and R2 files, and an integer replicate number. All four columns are required, and so is paired-end data. In this example, each condition name appears twice, with replicate numbers 1 and 2:

```csv
sample,fastq_1,fastq_2,replicate
CONTROL,/path/to/ctrl_rep1_R1.fq.gz,/path/to/ctrl_rep1_R2.fq.gz,1
CONTROL,/path/to/ctrl_rep2_R1.fq.gz,/path/to/ctrl_rep2_R2.fq.gz,2
TREATMENT,/path/to/treat_rep1_R1.fq.gz,/path/to/treat_rep1_R2.fq.gz,1
TREATMENT,/path/to/treat_rep2_R1.fq.gz,/path/to/treat_rep2_R2.fq.gz,2
```

**After the run: annotate the peaks.** The pipeline merges peaks across replicates into `consensus_peaks.bed`. In R, the reference loads `ChIPseeker` and `GenomicRanges`, then imports and annotates that file:

```r
library(ChIPseeker)
library(GenomicRanges)
peaks <- import("consensus_peaks.bed")
peakAnno <- annotatePeak(peaks, TxDb = TxDb.Hsapiens.UCSC.hg38.knownGene)
```

**Also after the run: analyze motifs.** The same consensus file is the input to the motif command:

```bash
findMotifsGenome.pl consensus_peaks.bed hg38 motifs/ -size 200
```